**Following a channel or thread with Claude Tag**

A follow makes Claude Tag watch another public Slack channel, or a thread in one. Claude must be a member of that channel.

```
@Claude follow #incidents and tell me here if anything mentions billing
```

Claude reads new messages there and acts in the conversation where you asked, without posting in the followed channel. It does not receive the messages while your conversation includes guests or is shared with another organization. Ask Claude to stop following when it no longer matters. A follow set up from a thread ends once that thread goes 7 days without a new message.